**The One-time sign-in codes switch in the Enterprise Admin Console**

**One-time sign-in codes** is the switch that lets Claude look for a sign-in code in a user's connected apps, such as email, when Claude Desktop on third-party (3P) is managed from the Enterprise Admin Console. The feature needs version 20.10192.0 or later. The admin turns on the built-in browser first and then turns on this switch in the same section. Such an organization doesn't set the `builtinBrowserSignInCodesEnabled` key. Each code that Claude finds becomes part of the conversation, goes to the inference provider, and stays in the conversation's history on the device.